Before pasting in YAML to allow another Model Context Protocol (MCP) server, look through the settings file of your self-hosted Claude Managed Agents server for MCP settings written earlier, perhaps when a first host was allowed. When they are present, the new hostname joins them. It goes under `allowed_hostnames` inside the existing `mcp` section, which is the one to edit.